An author with an idea for changing the Model Context Protocol (MCP) should weigh whether its shape lets it ship as an extension, and should build a prototype satisfying the Prototype Requirements. While no group has agreed to sponsor the idea, a draft pull request is the home for unfinished work. Consensus in the working group is the signal to write the proposal that the group will sponsor, the Specification Enhancement Proposal (SEP).